**My Python stream loop for Claude Managed Agents only handles `agent.message` and idle. What should I add to surface failures?**

Add a case for `session.error`, the event through which a Claude Managed Agents session (beta) reports errors on its event stream. Read the message defensively, falling back to a placeholder when `event.error` is empty:

```python
with client.beta.sessions.events.stream(session.id) as stream:
    for event in stream:
        match event.type:
            case "session.status_idle":
                break
            case "session.error":
                error_message = event.error.message if event.error else "unknown"
                print(f"\n[Error: {error_message}]")
                break
```

The conditional expression touches `event.error.message` only when `event.error` is set and yields `"unknown"` otherwise. This handler prints the message and leaves the loop.